# Pre-launch checklist: cost tracking for a research assistant with web search

This checklist covers a Claude API application that combines its own functions with Anthropic's web search tool. Client tools are the ones your application runs; server tools are the ones Anthropic runs on its infrastructure.

**1. Log `usage` on every call.** A tool use response reports input and output token counts in `usage`, exactly as a response without tools does. In the Python SDK:

```python
import anthropic

client = anthropic.Anthropic()
response = client.messages.create(
    model="claude-opus-5-6",
    max_tokens=4096,
    tools=[{"type": "web_search_20260209", "name": "web_search"}],
    messages=[{"role": "user", "content": "Summarize recent solar panel news."}],
)
print(response.usage)
```

**2. Sort your tools by where they run.** Client tools follow ordinary request pricing: total input tokens, with the `tools` parameter counted among them, plus output tokens. Server tools can bring usage-based charges in addition to those tokens.

**3. Add a budget line for searches.** Web search is billed for each search performed, on top of the tokens, so a forecast built from token counts alone leaves that charge out. If the roadmap includes the code execution tool, give it a line too, since it has usage-based rates of its own.

**4. Account for the text that tools contribute.** Three items add tokens:

- the names, descriptions and schemas in `tools`;
- `tool_use` blocks, which are Claude's structured calls and count in both responses and requests;
- `tool_result` blocks, which carry your tools' output and count in requests.

**5. Keep those items apart from the system prompt figure.** The API also adds a system prompt that enables tool use. Its per-model size, 285 tokens on Claude Opus 5.6 with `tool_choice` `auto` or `none`, excludes all three items in step 4.